An address like `https://mcp.example.com/mcp` is what Claude needs to reach a remote MCP (Model Context Protocol) server: an HTTPS endpoint where that server takes MCP requests. After entering it, two people may see different wording for the same sign-in setting, with **Sign in now** on one screen and **OAuth** on the other. That mismatch is expected. Both people are using the **Add custom connector** dialog, which comes in several forms that label certain authentication settings differently.